**How to see daily token usage for one project on Claude Platform (Python SDK)**

Workspaces divide a Claude Platform organization's API usage into separately tracked units. These steps set up tracking for one product.

1. **Plan before creating.** Decide what needs to be separated for billing, access control, and usage tracking. A workspace can belong to a specific project or product, so that its usage and costs are tracked on their own, or to a team or department, for cost allocation and access control.
2. **Name it for its purpose.** "Production - Customer Chatbot" or "Dev - Internal Tools" tells a reader what runs there.
3. **Set spend and rate limits.** They prevent unexpected costs and keep resource distribution fair.
4. **Query the Usage and Cost Analytics API.** This is the API for tracking usage and costs by workspace. In the Python SDK, the usage call sits under `client.beta`:

```python
import anthropic

client = anthropic.Anthropic()

rows = client.beta.organization.analytics.usage.list(
    starting_at="2026-09-01T00:00:00Z",
    ending_at="2026-09-08T00:00:00Z",
    time_bucket_width="1d",
    workspace_ids=["wrkspc_01JwQvzr7rXLA5AGx3HKfFUJ"],
    group_by=["workspace_id"],
)

for row in rows:
    print(f"{row.starting_at} {row.group.workspace_id}: {row.usage.total_tokens}")
```

Replace the ID with that of the project's workspace. The `"1d"` bucket width gives daily figures, and each printed line shows the bucket's start time, the workspace ID, and the total tokens.

5. **Keep watching.** Monitor workspace-level consumption with the same API, and review membership periodically so that only appropriate users have access.

Traffic that ran in the organization's default workspace is reported under the default workspace's own `wrkspc_` ID.